"Clean, isolated state per trial" is a harness check in the audit checklist of the eval-audit-and-sweep skill, part of Anthropic's "Picking the Right Model" workshop materials. It directs Claude to read an eval's setup and teardown code and confirm that every trial begins in a fresh environment. No files, database rows, git history, environment variables or cached results should remain from an earlier trial or task. The checklist names three harms of shared state: one task's side effects leak into another's score, an agent can read hints left by an earlier run, and results come to depend on execution order.